Client credentials and the token exchange leave Claude for whichever token and registration URLs are stored on an MCP tunnel connector in Claude Enterprise, so those URLs are restricted. Two kinds pass: an address under `tunnel.anthropic.com`, or a public `https://` address reachable by Claude whose scheme, host, and port match the **Authorization endpoint** value. A URL on any other origin isn't accepted. The rule covers the **Token endpoint** and **Registration endpoint (optional)** fields of the Tunnel OAuth configuration.